The `plugin_id` and `target` path parameters tell the Claude API's Remove Plugin Installation Setting endpoint what to delete. Both are strings in the path `/v1/organizations/plugins/{plugin_id}/installation_settings/{target}`. `plugin_id` is the ID of the Plugin and is prefixed `plugin_`. `target` takes one of two forms: the literal `organization`, which selects the Plugin's organization-wide setting, or the ID of an RBAC Group, prefixed `rbac_group_`, which selects that group's own setting. The endpoint is part of the Plugins API for Claude Enterprise organizations.